Users of a plumbing-supplies assistant in one city keep getting search results for shops on another continent. Long catalog pages also flood the conversation, and a second agent that only summarizes supplied links has no reason to search.

All three complaints are settled in one place in Claude Managed Agents (beta): the toolset `configs` entry for the web tools, `web_search` and `web_fetch`.

- `user_location` localizes search, which addresses the faraway shops.
- `max_content_tokens` caps how much fetched content comes back, which reins in the catalog pages.
- `enabled` turns a tool on or off, so the summarizing agent can keep `web_fetch` and drop `web_search`.

Since `tools` is a field of the agent, these changes are made by updating it with `POST /v1/agents/{id}`, or by editing its file and re-running `ant apply` if it is managed that way. Sessions already running keep their pinned version.